A logger that writes one record per streamed Claude Messages API response needs three things: the moment the message begins, the reason it ended along with its usage, and the moment it is finished. Each has its own event type. Metadata comes once at the beginning in `message_start`. The `stop_reason` and usage figures are carried by `message_delta`. Completion is announced a single time, at the end, by `message_stop`.

```typescript
for await (const event of stream) { // stream from client.messages.stream({...})
  switch (event.type) {
    case "message_start": console.log("began"); break;
    case "message_delta": console.log(event.delta.stop_reason, event.usage.output_tokens); break;
    case "message_stop": console.log("complete"); break;
  }
}
```